**Q: How does an internal investigation work in Claude for Legal? Is each step a different skill?**

No, a single skill named internal-investigation backs five commands in the employment-legal plugin of Anthropic's Claude for Legal:

```
/employment-legal:investigation-open
/employment-legal:investigation-add
/employment-legal:investigation-memo
/employment-legal:investigation-query
/employment-legal:investigation-summary
```

The open command starts a new internal investigation matter, and add puts data such as documents and notes into an open investigation. With memo you draft or update the privileged investigation memo. The query command lets you ask questions against an open investigation log, and summary drafts an audience-specific summary from the investigation memo. The memo and summaries are drafts for attorney review.